A podcast app's comment screener crashes with a `KeyError` on friendly comments. Its prompt asks Claude for JSON with `violation`, `categories` and `explanation`, and says to include the explanation only when there is a violation. The code, however, always reads `assessment["explanation"]`. The parsing pattern for Claude moderation replies in the Python SDK avoids this:

```python
import json

text_block = next(block for block in response.content if block.type == "text")
assessment = json.loads(text_block.text)

contains_violation = assessment["violation"]
violated_categories = assessment.get("categories", []) if contains_violation else []
explanation = assessment.get("explanation") if contains_violation else None
```

The `response` variable is the result of `client.messages.create` on the Claude API. The first line selects the first content block whose type is `text`, and `json.loads` turns its text into a dictionary. Categories and explanation are read only on a violation. For a clean comment, the app receives `[]` and `None`.